A lawyer at an insurer spends nearly all his time defending claims, but this week he needs to ask a co-defendant to contribute to a loss. Will a tool set up for his defense practice handle that?

The demand-draft skill in the claude-for-legal litigation-legal plugin reads `## Side` in the practice profile. Plaintiff/claimant is its default posture, since a demand letter asserts a claim. Defense/respondent users may still send a counter-demand, a demand for contribution or a demand in an unrelated matter, so the skill confirms before drafting: "You said defense is your default. Is this matter plaintiff-posture for you (you're asserting a claim), or is this a different posture?" For a profile set to both/varies, it asks per draft which posture applies, because tone and default signer may differ.